The Add flow of the ai-inventory skill, in Anthropic's ai-governance-legal plugin (claude-for-legal repository), is an interview that asks one field at a time or accepts pasted input. Five fields are required: `name`, `owner`, `description`, `status` and `eu_nexus`. Status takes one of four values:

```
planned | in_development | in_production | deprecated
```

Everything else can be deferred, and the skill has Claude say so explicitly, pointing to `/ai-governance-legal:ai-inventory classify <id>` for doing the EU AI Act classification later.